A video engineer is saving frames from a Zoom meeting to disk on Linux and needs to know how many bytes to write per frame, and whether rows carry padding she must skip.

According to the Linux guide in the Zoom plugin for Claude, the Zoom Meeting SDK for Linux delivers raw frames as `YUVRawDataI420` in YUV420 (I420) format. The data is contiguous and planar, split into Y, U and V planes, with no strides, so each plane can be written whole. Width and height come from `GetStreamWidth()` and `GetStreamHeight()`. The Y plane from `GetYBuffer()` is width × height bytes. The U and V planes, from `GetUBuffer()` and `GetVBuffer()`, are each (width/2) × (height/2) bytes.

```cpp
void onRawDataFrameReceived(YUVRawDataI420* data) override {
    int width = data->GetStreamWidth();
    int height = data->GetStreamHeight();

    outputFile.write(data->GetYBuffer(), width * height);
    outputFile.write(data->GetUBuffer(), (width / 2) * (height / 2));
    outputFile.write(data->GetVBuffer(), (width / 2) * (height / 2));
}
```